# Telemetry changes in Claude Code 2.1.121 to 2.1.126

Claude Code reports activity through OpenTelemetry (OTel), an open standard for observability data such as spans and log events. Three releases in late April and early May 2026 changed what that data contained.

**Request spans.** Version 2.1.121 (April 28, 2026) added three items to LLM request spans: `stop_reason`, `gen_ai.response.finish_reasons` and `user_system_prompt`. The third was gated behind `OTEL_LOG_USER_PROMPTS`.

**Log events.** Version 2.1.122, released the same day, introduced the `claude_code.at_mention` log event for `@`-mention resolution. It also changed a data type: numeric attributes on the `api_request` and `api_error` log events began to be emitted as numbers, where earlier versions had emitted strings.

**Skill activation.** Version 2.1.126 (May 1, 2026) widened the `claude_code.skill_activated` event so that it fired for slash commands that the user typed. The event also gained an attribute, `invocation_trigger`, which took one of three values:

- `"user-slash"`
- `"claude-proactive"`
- `"nested-skill"`

A team comparing activation counts across that date should account for the wider coverage, because user-typed slash commands started to fire the event only with 2.1.126.

**Analytics on host-managed deployments.** One further change in 2.1.126 concerned analytics rather than an OTel event. Host-managed deployments, meaning those that use `CLAUDE_CODE_PROVIDER_MANAGED_BY_HOST`, stopped automatically disabling analytics on Bedrock, Vertex and Foundry.

Running `claude --version` shows the installed version, which tells an operator which of these changes a given machine has received.